The browser's current sign-in decides which organizations a customer is offered when linking billing to a developer's app. If someone has two Claude accounts and the first one is signed in, organizations that belong only to the second account are not offered. This is how approval works in Linked billing, a Claude API feature in beta that has a customer's organization pay for an app's usage. The page that behaves this way is the approval page on `auth.claude.com`.